**Prompt arguments in MCP**

Prompt arguments are the values a Model Context Protocol (MCP) client provides when it requests a specific prompt. On the server they are passed as keyword arguments to the prompt function, which uses them to customize the prompt content. Take a "format" prompt that expects a `doc_id` parameter: the value the client sends for `doc_id` is passed through and interpolated into the actual prompt text. In a Python client, the arguments travel in the `args` dictionary:

```python
async def get_prompt(self, prompt_name, args: dict[str, str]):
    result = await self.session().get_prompt(prompt_name, args)
    return result.messages
```